**Turning down a request for more spending room from a script**

Marta runs IT operations at a logistics company. A member of her organization has asked for a higher spending cap, the finance team said no, and she wants her internal tool to record that refusal.

The Claude API covers this with Deny Spend Limit Increase Request, an endpoint in its beta organization API. It acts on a pending spend limit increase request and denies it. Her tool sends a POST to this path:

```
POST /v1/organizations/spend_limit_increase_requests/{spend_limit_increase_request_id}/deny
```

The single path parameter, `spend_limit_increase_request_id`, is a string holding the ID of the request to refuse. Marta's tool puts that ID in the URL, between `spend_limit_increase_requests/` and `/deny`.